**Worked example: giving the finance assistant access to an outside API**

A developer has provisioned the CopilotKit finance assistant quickstart from anthropics/claude-quickstarts and now wants its Claude Managed Agent to call one specific API from inside its container.

**Why the call fails at first.** The chat endpoint has no auth, so setup keeps the blast radius small. The container runs with `networking: limited` and an empty `allowed_hosts`, which leaves it bash and files for calculations but no outbound network.

**Which files to edit.** The `ant` CLI's `apply` command built two persistent resources from files. The container came from `environments/financial-assistant.yaml`, so the developer adds the API's host to `allowed_hosts` there. The agent came from `agents/financial-assistant.md`, where frontmatter is configuration and prose is the system prompt. The developer edits that prose to mention the API.

**How to publish.** An agent is created once and referenced by ID on every session, so no second agent is needed. The developer runs the command without arguments:

```sh
ant apply
```

A bare `ant apply` reconciles every file that the lockfile tracks and publishes a new version of the same agent.

**Why a restart follows.** The lockfile is `claude-lock.json`. It records the agent ID, the environment ID and the agent's version, and the server reads it at boot and pins sessions to the version it finds. The developer therefore restarts the server.

**What to commit.** The claude-quickstarts repository ignores `claude-lock.json`, since every reader creates their own resources. For a project of one's own, the README says to commit it.